Source code does not reveal where it is deployed, who is able to reach it, or what risks a team has chosen to accept. In Claude Security (beta, Claude Enterprise), a team can pass those details along by writing notes or adding documents like architecture docs, and they influence which issues get flagged and the ratings they receive. The context is kept in each Project's threat model. Reading it, editing it, or adding documents happens on the Project's Resources tab, with editing open to members who have the Full role.